A vault credential in Claude Managed Agents (beta, header `managed-agents-2026-04-01`) stores authentication for a third-party service, and three things on it can be updated after creation. The first is the secret values, which is how rotation works. The second is `display_name`. The third is `injection_location`, available only on environment variable credentials, which controls whether the secret is substituted into request headers, the request body, or both. In the Python SDK, the update method is `client.beta.vaults.credentials.update`.